**I'm pretty new to mobile dev and I'm wiring up Zoom's Video SDK in React Native. I figured my app generates the JWT itself right before joining. Is that how it goes?**

No, not in the pattern that the Zoom plugin lays out. In the React Native Video SDK skill of that partner-built plugin (in the anthropics/knowledge-work-plugins repository), signing the Video SDK JWT, a JSON Web Token, is the backend's job. The app's part is to put that signed token into the `token` field of the join config that it passes to `zoom.joinSession`:

```ts
await zoom.joinSession({
  sessionName: 'my-session',
  token: '<VIDEO_SDK_JWT>',
  userName: 'Mobile User',
  audioOptions: { connect: true, mute: false },
  videoOptions: { localVideoOn: true },
  sessionIdleTimeoutMins: 40,
});
```

Here `<VIDEO_SDK_JWT>` is a placeholder for the token that your backend signed.